**Q: I ported my MCP server from Mac to Windows. It cleans up on SIGINT, so I figure Claude Code will trigger the same handler there. Anything to change?**

Yes, since the `SIGINT`, `SIGTERM`, `SIGKILL` sequence is what Claude Code uses on macOS and Linux. On Windows, it stops a stdio MCP server (one running as a local process) by closing the server's stdin. If the process is still running 300 milliseconds later, Claude Code ends the server's process tree.

For the Windows version, treat stdin closing as the cue to shut down. Any work such as saving state or removing lock files must finish within those 300 milliseconds. This happens whenever Claude Code disconnects the server, including when your session ends.